Grading can run to completion and still leave the claude-api skill's eval report with no visible scores. The full viewer signals this with a dash where a metric value belongs in its Eval table, and the lite report leaves the variant's column empty. One cause shared by both symptoms is the format the runner used for each result's score. The runner has to write `grade` as a dict mapping every metric id to a number, `{metric_id: number}`.